**No endpoint for taking an admin out of an Enterprise organization**

A developer searching for an API call that removes an admin from a Claude Enterprise (claude.ai) organization won't find one that works: the Admin API doesn't support it for this organization type. This differs from Claude Console organizations, where removal through the API is generally possible with the right credential. For Claude Enterprise, open the claude.ai organization settings at https://claude.ai/admin-settings and remove the admin there.